# Design note: rolling out the Salesforce plugin to managed Claude Desktop devices

**Goal.** Let Claude in Claude Desktop work with our Salesforce records. This takes the Salesforce plugin plus Salesforce's hosted MCP server. Admins can configure both in the Enterprise Admin Console under **Desktop 3P** or through managed configuration, meaning MDM or a bootstrap server. The plugin's marketplace is one that Claude Desktop already offers preconfigured. Our devices are under MDM, so this note uses managed configuration and covers plugin distribution only.

**Baseline.** The marketplace is added with this entry in `allowedPluginMarketplaces`:

```json
{
  "source": "github",
  "repo": "salesforce/salesforce-skills",
  "ref": "claude-prod-ga"
}
```

**Option A: user installs.** With the entry above and no installation preference, the marketplace has the status **available**. Every user installs the plugin once from **Plugins** in the app.

**Option B: automatic install.** The plugin can be placed on every device with no action from users. Two changes are needed together: the installation preference becomes `auto_install`, and `ref` changes from `claude-prod-ga` to a commit SHA. The SHA is required for this option and must be the full 40 characters.

**Device prerequisites under either option.** Machines running a Claude Desktop version older than 20.12914.0 must have Git, which they need to fetch the marketplace. All machines, on any version, must be able to make outbound HTTPS connections to `github.com`, `api.salesforce.com` and our Salesforce login host.

**Decision.** Option A for the pilot group, after IT verifies app versions and firewall rules.